The bash tool declaration in the Claude API is a two-field object:

```json
{"type": "bash_20250124", "name": "bash"}
```

Python, TypeScript, Ruby and cURL integrations all use this plain object as written, with no typed class around it. The `type` selects Anthropic's built-in bash tool, whose input schema is part of the model, so no `input_schema` is added. Once the tool is declared, Claude can return `tool_use` blocks that ask the application to run shell commands locally.